**Who can close an in-scope SEP on MCP filesystem semantics**

Closing or triaging an SEP (an MCP proposal) that falls within the scope of the Model Context Protocol Filesystems Working Group is an autonomous decision, provided that the reasons for it are documented. Scheduling meetings, arranging their logistics and ranking proposals inside the group are autonomous as well, and the charter attaches no rationale requirement to those. The authority for all of these decisions belongs to the WG Leads of the Filesystems Working Group.